**Q: I supervise a law school clinic and haven't tried Anthropic's legal-clinic plugin yet. Before I sit down with `/legal-clinic:build-guide`, what will the finished guide actually contain?**

The skill, from Anthropic's claude-for-legal repository, fills in a markdown template with five sections:

1. Intake
2. Pedagogy posture (how much the skills do versus how much the student does)
3. Review gates (which work product needs your review)
4. Cross-plugin checks (skills from other plugins that students may use under supervision)
5. Local rules and jurisdiction

Above those sits a header that records the date of the last update and your name as supervising attorney, taken from the plugin's CLAUDE.md configuration file:

```markdown
**Last updated:** [date]
**Authored by:** [supervising attorney name from CLAUDE.md]
```